A formatted result that appears in the CLI of the Claude Academy course's example Model Context Protocol (MCP) client is the last of four steps. Just before it, Claude carried out whatever tool calls the request needed. Claude was working from a complete prompt that the system had sent, and that prompt had first been retrieved with the user's arguments filled in. This chain is what happens when a user runs an MCP prompt, for instance "format", from the command line.